When code fails on one AI coding platform, Claude reads the stack trace, finds the root cause and applies a fix with no human involved. On the same platform it checks that the user interface works by using its vision capabilities, and it chooses tech stacks and implements design patterns as part of making architecture decisions. This description comes from Anthropic's case study of Emergent, which leaves the model version unstated.